An in-house lawyer moved from a retail company to a software company, and the add-ons his tool suggests still fit his old industry. He wonders whether the suggestions were fixed at setup. In the Legal Builder Hub plugin, part of Anthropic's claude-for-legal GitHub repository, they are not, because the practice profile behind them is read afresh each time.

The practice profile is the configuration file stored here:

```
~/.claude/plugins/config/claude-for-legal/legal-builder-hub/CLAUDE.md
```

The hub re-reads it on every run of `/legal-builder-hub:registry-browser`, which searches watched registries for community skills, and on every run of `/legal-builder-hub:related-skills-surfacer`, which suggests skills based on recent work. Adjusting the practice type, industry or watched registries in the profile therefore sharpens future recommendations. Once he changes the industry, the next run of either command works from the new value.